The computer use toolset and the browser use toolset can both be declared in one Claude API request. They work independently, and each has its own coordinate frame. Some member tools, including `screenshot` and `key`, have the same name in both, and the `toolset_name` value on the `tool_use` block shows which toolset a call belongs to. Calls to `computer_toolset_20260801` carry `"toolset_name": "computer"`. The browser use tool is intended for tasks that stay inside webpages.